A program calling Claude Managed Agents on Amazon Bedrock (beta) with credentials loaded into its shell needs attention when those credentials expire: refresh them by repeating the export, then restart the program. Exported credentials also win over `AWS_PROFILE` within that shell, so the profile named in that variable is not the one in effect. Both behaviors apply to credentials loaded with `aws configure export-credentials` from AWS CLI version 2 (substitute your profile name for `my-profile`):

```bash
eval "$(aws configure export-credentials --profile my-profile --format env)"
```